`/wp-repo-standard:submit` is the submit command of WP Repo Standard, a plugin in the Claude marketplace. It prepares a WordPress plugin or theme for the WordPress.org plugin or theme directory and sees it through review. According to the plugin's listing, part of that work is an audit of the code, the readme and the package against what reviewers flag.